A charity's fundraising officer sent trustees a link to a campaign diagram last quarter. Now she wants to retire that link, issue one for the new campaign, and check who is working on the diagrams with her.

Three tools in the MindMeister MCP server relate to sharing. The server connects a MindMeister workspace to an AI assistant once that assistant is authorized, and it is offered through the MindMeister plugin in the Claude marketplace. The tools are:

```
mm_share_links_create
mm_share_links_delete
mm_collaborators_list
```

`mm_share_links_create` makes a share link, and MindMeister describes sharing mind maps as view-only links, which fits trustees who only need to look. `mm_share_links_delete` removes a share link, so it covers last quarter's. `mm_collaborators_list` lists collaborators, and it is the only tool in the `mm_collaborators_` group on the plugin's tool list.